**Q: Claude Sonnet 5.6 has more room than Claude Haiku 4.5, so we're thinking of letting conversations run much longer. Any catch? Old thinking gets thrown away after each turn anyway, doesn't it?**

The extra room is real: Claude Sonnet 5.6 has a larger context window and a larger output limit than Claude Haiku 4.5, Claude Sonnet 4.5 and Claude Sonnet 4.

Your assumption about thinking is wrong for this model, though. On Claude Sonnet 5.6, thinking from earlier turns stays in context and is billed as input. That means long conversations can cost more, so include the retained thinking in your cost estimates before you raise conversation lengths.